Sofia installed her company's Claude Code plugin and picked the color scheme that came with it. The error text is hard for her to read, and she wants to change the color without altering the version that the plugin ships.

She can edit it in `/theme`, the picker where plugin themes appear with her own. Themes that come from a Claude Code plugin are read-only, so Claude Code doesn't write her change into the plugin's `themes/<slug>.json` file. It saves the edit as a copy in her own themes directory, where users keep custom theme files (`~/.claude/themes/`).

This also answers a question for the plugin's author: a user's edit in `/theme` never modifies the shipped theme. To change the colors in the plugin itself, the author edits the theme file in the plugin.